**Error: `Specify at most one of --web, --cli, or --tui.`**

This message appears when two mode flags are passed while starting the MCP Inspector, the tool for debugging Model Context Protocol (MCP) servers. The fix is to keep a single one of `--web`, `--cli` and `--tui`, or to pass none and get the default, `--web`. The mode flag belongs to the thin launcher that `npx @modelcontextprotocol/inspector` executes, a binary called `mcp-inspector`. Apart from the mode flag, the launcher owns only `-h` / `--help`.